**No daily cap, yet still blocked**

Samir supports staff at a university press. After granting an editor more Claude spending room, his tool showed no cap for the daily window, so he told her she had no limit. She was stopped again later that month.

The Claude API's beta Approve Spend Limit Increase Request endpoint returns a `spend_summary`, which is a per-member row of the effective-limit report (`GET /spend_limits/effective`). Each row covers one `period`. Its `amount` is the effective limit in the currency's minor unit (cents for USD), and `null` means no limit applies for that row's `period` only. Each period resolves independently, so another period may still cap the member: a null daily amount can coexist with a monthly cap. Samir now checks the other periods in the effective report before answering.